**I was going to unlink a customer tonight and ask them to reapprove whenever they get around to it. Any problem with that?**

Yes, billing through their connection would be off for the whole wait. When you relink a customer in Claude Platform OAuth Linked billing (beta), billing stops at the unlink and resumes only once your exchange of the new approval's code succeeds. If they take days to approve, the gap lasts days.

Schedule it before you unlink anything. Agree on a time with a person who holds the Admin or Billing role in the customer's organization. At that time, unlink, send them to approve with their existing user profile and the same scope, and exchange the code.